**Writing a dream's result back into its input store**

A dream, the Claude API's beta job for reorganizing a memory store from past sessions, can put its result into the store that it read. The credential needs permission to write memory stores, or `POST /v1/dreams` answers with a 403 error. A 409 error comes back when an earlier dream of this same kind on that store has not fully stopped. The output ID has to match the input ID. The setting is `output_behavior` with `type: "update_existing"`.

```json
{
  "inputs": [
    {"type": "memory_store", "memory_store_id": "memstore_..."},
    {"type": "sessions", "session_ids": ["sesn_..."]}
  ],
  "model": "YOUR_MODEL_ID",
  "output_behavior": {"type": "update_existing", "memory_store_id": "memstore_..."}
}
```

Both `memstore_...` placeholders stand for one store.